**Two bucket choices before Save on Claude Models on Google Cloud**

Filling in only **Sealed Safety Data storage** leads to a failed save for workspaces on Claude Models on Google Cloud (Anthropic managed). They also need a bucket under **Safety Case and Transcript storage**, and when that option isn't displayed, the next move is to reach your Anthropic account team rather than save. These choices belong to Enterprise Frontier Safeguards (EFS, in beta). You make them in the Claude Console on the workspace's Data retention page, after selecting the **Enterprise Frontier Safeguards** card.